**I wanted Claude to request fewer Microsoft permissions, so I added a `scopes` array to our local Microsoft 365 connector entry in Claude Desktop on 3P. Now the entry doesn't load. What did I get wrong?**

Claude Desktop rejects any such entry that has a `scopes` array. The field you want is `scope`, singular, and its value is one string of delegated Microsoft Graph scopes separated by spaces:

```json
{
  "name": "Microsoft 365",
  "server": "microsoft365",
  "tenantId": "DIRECTORY_TENANT_ID",
  "clientId": "APPLICATION_CLIENT_ID",
  "scope": "User.Read Mail.Read Calendars.Read offline_access"
}
```

The `scope` field in the `managedMcpServers` entry is optional. When you set it, the connector requests your list instead of the default read set, so the list replaces the defaults. Without it, the connector requests the standard read scopes.